Marisol runs operations for a small catering company. She has a bot server working on her laptop and wants coworkers to reach it by typing a short command in their chat channels. The chatbot setup example in the Zoom plugin's team-chat skill, a partner-built plugin in Anthropic's knowledge-work-plugins repository, shows where to make that connection.

She opens her app in Zoom Marketplace and goes to **Features** → **Team Chat Subscription**. In **Bot Endpoint URL** she enters the server's public HTTPS address followed by `/webhook`, the route where the sample server receives Zoom's events. For local testing, that address comes from ngrok, which exposes her local port:

```bash
ngrok http 4000
```

With an ngrok address of `https://abc123.ngrok.io`, the endpoint is `https://abc123.ngrok.io/webhook`. She then fills in **Slash Command**, which the example sets to `/mybot`, and clicks **Save**.